**Q: I'm wrapping the Claude Agent SDK for Python in my own library and keep copying the list of effort strings into my type hints by hand. Does the SDK ship a type for those?**

Yes. Version 0.2.82 of the Claude Agent SDK for Python added a public `EffortLevel` type alias and exported it from the package root, for downstream SDK wrappers and type annotations like yours. At that release it covered the effort level strings `"low"`, `"medium"`, `"high"`, `"max"` and `"xhigh"`.

```python
from claude_agent_sdk import ClaudeAgentOptions, EffortLevel

def build_options(effort: EffortLevel) -> ClaudeAgentOptions:
    return ClaudeAgentOptions(effort=effort)
```

Your wrapper needs SDK version 0.2.82 or later for this import.